Work too large for a single sprint needs a container in the Canopy project management app: something that groups stories, tasks and bugs, derives its progress from them, shows up on the Roadmap timeline, may carry due dates and has a color to identify it. That container is the epic. The Canopy build plan, kept in Anthropic's archived riv2025-long-horizon-coding-agent-demo repository, lists it among five issue types in total, alongside story, task, bug and subtask.